A warehouse operations lead has read plenty about delegating work to AI but hasn't tried it, partly because he expects to fumble. Austin Lau of Anthropic closed his June 3, 2026 article on Claude Cowork, the workspace in the Claude desktop app for handing tasks to Claude, with a small assignment. Pick one repetitive task that you do every week, try Claude Cowork on it, and see what comes back. For the operations lead, that might be the Friday shipment tally. Lau acknowledges that the first few tasks might feel a little awkward. He expects that to pass: after a few tries, he says, users quickly go from "how do I use this" to "what do I hand it next." The lead's next move is to choose that single weekly task and run it once in Claude Cowork.